Farid, a DevOps contractor, has been asked to give a client's new analytics product its own Kubernetes environment on Ankra. He keeps a mental checklist for such jobs and knows how easily certificates or domain records get left until last.

The Ankra plugin for Claude has a slash command for the job:

```
/ankra-new-cluster
```

This command stands up a new Ankra cluster. It covers seven things: provider, region, instance family, GitOps, ingress, DNS and TLS. The first three concern where the cluster runs and on which kind of machines. The other four go beyond the machines, taking in GitOps along with the ingress, DNS and TLS items that Farid tends to leave for the end.

With the plugin added to Claude, he starts the client's cluster from that command and brings his choices of provider, region and instance family.